`claude doctor` reporting auto-updates as enabled is a warning sign on a device set up for Claude for Government, where Claude Code is in early access. It applies when the command is run before sign-in on the standard installer or an npm install of the Claude Code command-line tool. The likely cause is that the `env` block, the environment variables in the managed settings, did not reach Claude Code. Compare the deployed settings with the sample managed settings for Claude for Government, then restart Claude Code.